**How to Design a Claude Skill Around the Three Core Principles**

Anthropic's "Complete Guide to Building Skills for Claude" lists progressive disclosure, composability and portability as the core design principles for skills. The steps below apply them in order.

1. **Create the folder and its required file.** A skill is a folder, and the one file it must contain is SKILL.md, with instructions in Markdown and YAML frontmatter. The `scripts/`, `references/` and `assets/` folders are optional and can be left out.

2. **Arrange content for progressive disclosure.** This principle splits a skill into three levels, the frontmatter, the SKILL.md body and the linked files, so that the whole skill does not have to be in context at once.

3. **Write for composability.** The guide states that Claude can load multiple skills simultaneously. A skill should therefore work well alongside others and should not assume that it is the only capability available.

4. **Check portability.** According to the guide, skills work identically across Claude.ai, Claude Code and the API. A skill created once works on all of these surfaces without modification, on one condition: the environment has to support any dependencies the skill requires. Before counting on a skill in a new environment, compare what it depends on with what that environment supports.